"Worth carrying over as they are" is the list in the single loop plan for the support-desk example of anthropics/single-agent-loop-kit (as-tool run, 2026-10-09) of prompt rules that survive folding subagents into the main agent. It includes the date format from `shipping.md:6` (dates as "October 3") and the rules from `diagnostics.md:3-5`: ERR lines matter, WARN lines are informational, five sentences, no pasted log lines. It also includes the allowed return reasons in `returns.md:18-19`, which the plan says would be better as an enum on `create_return`.